**One place to see lifecycle status for all Claude models? Not just Mythos.**

Use the "Model deprecations" page in the Claude Platform documentation: https://platform.claude.com/docs/en/about-claude/model-deprecations. Its scope is every Claude model, so Claude Mythos 5, Claude Fable 5.2, Claude Opus 5.6, Claude Sonnet 5.6 and Claude Haiku 5.5 can all be checked there.

Lifecycle status tells you where a model currently stands. Claude Mythos 5 (`claude-mythos-5`), for example, has the status "Active (verification required)". The qualifier is there because only organizations verified through Anthropic's verification programs, such as the Cyber Verification Program, can use that model. Retirement commitments for each Claude model are on the Model deprecations page as well.